An operations lead at a small design studio is comparing note-taking add-ons for Claude. Before she picks one, she wants to know how many actions each offers and which kinds of content those actions reach.

For Craft, the "Notes & second brain" plugin on the Claude Marketplace, the listing answers with 24 named tools. They cover eight areas, which can be read from the tool names:

- Blocks: six tools, such as `blocks_get`.
- Markdown: one tool, `markdown_add`.
- Collections: one tool, `collections_list`.
- Collection schemas: three tools, such as `collectionSchema_create`.
- Collection items: four tools, such as `collectionItems_add`.
- Tasks: four tools, such as `tasks_update`.
- Documents: four tools, such as `documents_create`.
- Folders: one tool, `folders_list`.

Those counts add up to 24, which gives her a concrete figure and a coverage list for Craft's row in the comparison.